# Annotated environment file: Claude Opus 5.6 model IDs

A team that deploys one agent to several platforms keeps the Claude Opus 5.6 identifiers in a single file. The variable names are the team's own, and the values are the IDs that each platform expects.

```text
MODEL_CLAUDE_API=claude-opus-5-6
MODEL_BEDROCK_RUNTIME=global.anthropic.claude-opus-5-6
MODEL_CLAUDE_PLATFORM_AWS=claude-opus-5-6
MODEL_GCP_GOOGLE_MANAGED=claude-opus-5-6
MODEL_GCP_ANTHROPIC_MANAGED=claude-opus-5-6
MODEL_FOUNDRY=claude-opus-5-6
```

**Lines 2 and 3** are both AWS, and they differ. Amazon Bedrock (bedrock-runtime) needs the `global.anthropic.` prefix, whereas Claude Platform on AWS uses the unprefixed ID. Merging them into one AWS variable would send the wrong string to one service.

**Lines 4 and 5** stand for Claude Models on Google Cloud, which comes in a Google managed offering and an Anthropic managed offering. Claude Opus 5.6 is available in both under the ID used on the Claude API. The team keeps two lines only to record that the offerings are distinct.

**Line 6** leaves out a requirement that a model string cannot express. On Microsoft Foundry, Claude Opus 5.6 needs the **Hosted on Anthropic** hosting option, so whoever sets up Foundry has to select it in addition to supplying this ID.

**How long the values stay useful.** Claude Opus 5.6 was released on December 21, 2026 with the status Active (latest), and its retirement is not sooner than December 21, 2027. The team sets a reminder ahead of that second date to look at the model's status again.